Lena keeps a tally on paper of how often she stops Claude mid-response, hoping to learn whether her prompts are improving. Claude Code v2.1.335 or later can keep the record for her with an `Interrupt` hook, a command that runs when an interrupt ends Claude's turn in the main conversation.

She adds this to `.claude/settings.json`, which uses the jq tool to pick two fields from the hook's JSON input:

```json
{
  "hooks": {
    "Interrupt": [
      {
        "matcher": "user",
        "hooks": [
          { "type": "command", "command": "jq -c '{source, reason}' >> ~/claude-interrupts.log" }
        ]
      }
    ]
  }
}
```

The `matcher` limits logging to interrupts whose `source` is `user`. To test it, she presses `Esc` while Claude is responding, and the hook appends `{"source":"user","reason":"stop"}` to `~/claude-interrupts.log`. Removing `matcher` would log the other sources as well.